# A Claude trace that starts mid-conversation

You sent a system prompt and a long history, yet the Full content request span in your OpenTelemetry trace shows only later messages. When content is over the span's limit, the Claude API or Anthropic SDK removes the system prompt and oldest messages first. Tool spans are cut from the other direction, losing the final blocks of the result. An image or document, meanwhile, appears only as its type. To confirm that a span was shortened, check for a value of `true` in `anthropic.content.truncated`.